**Questions and answers on options, volatility and estimates in the LSEG Financial Analytics Plugin**

*How does a command in the plugin identify the tool it needs?*
It uses the exact MCP tool name from LSEG's LFA MCP Server, such as `bond_price` or `interest_rate_curve`. The 11 category placeholders, among them `~~options`, `~~volatility` and `~~qa`, group the tools for clarity. The other eight are `~~bond-pricing`, `~~fx-pricing`, `~~ir-curves`, `~~credit-curves`, `~~fx-curves`, `~~swaps`, `~~time-series` and `~~yieldbook`.

*Which option types can be valued?*
`option_value` supports vanilla, barrier, binary and Asian options. Its output is the premium, risk metrics and the five Greeks that measure an option's sensitivities: delta, gamma, vega, theta and rho. A user who needs to see the templates available for pricing calls `option_template_list`.

*How do the two volatility surface tools differ?*
`equity_vol_surface` gives implied volatility surfaces for equities and indices identified by RIC, and for futures identified by RICROOT. `fx_vol_surface` covers currencies, builds its surface with the SABR model and reports it across tenors and delta strikes.

*Where do forecasts and reported results for a company come from?*
Forecasts come from `qa_ibes_consensus`, which returns IBES analyst consensus for EPS, revenue, EBITDA and DPS, along with the number of analysts, the dispersion and the high/low range. Reported results come from `qa_company_fundamentals`, which holds historical fiscal year metrics from the income statement and balance sheet.